**How many tools does the Abacum plugin give Claude, and which ones are for finding and querying data?**

The Abacum plugin's page in the Claude marketplace lists 24 tools, and every name begins with the prefix `abacum_`. The data and query tools among them include these seven:

- `abacum_describe_data`
- `abacum_execute_sql`
- `abacum_search`
- `abacum_list_tables`
- `abacum_unload_tables`
- `abacum_get_datasets`
- `abacum_describe_dataset`

The remaining names concern models, scenarios, variables, variance analysis, spaces, skills, input tables and edits. Abacum is a business planning platform, and according to the listing Claude can only reach what your Abacum user can see. The page warns that Anthropic cannot verify that a developer's tools won't change.